`iss` in a Claude Platform OAuth (beta) client assertion, the identity provider's JWT that authenticates an app, holds that provider's issuer URL, written exactly as it was registered through Workload Identity Federation. It is one of five mandatory claims, with `sub`, `aud`, `iat` and `exp`. `iat` records when the provider issued the JWT. `exp` may come no later than the issuer's maximum lifetime after `iat`, and that lifetime defaults to 1 hour.

```json
{
  "iss": "https://idp.example.com",
  "sub": "workload:prod:claude-integration-backend",
  "aud": "https://auth.claude.com",
  "iat": 1791230000,
  "exp": 1791230300
}
```